"Our audit committee is active and our code of conduct is strong," said the operations director at a distribution company. "Can we drop the step where someone matches each purchase order, receipt and invoice?"

The audit-support skill in Anthropic's finance plugin points against that. It describes audit committee oversight and the code of conduct as entity-level controls, which are broad controls that operate across the organization and affect multiple processes. According to the skill, such controls can mitigate but typically cannot replace process-level controls in SOX 404 compliance. The three-way match of purchase order, receipt and invoice works inside one process, so strong oversight at the top would typically not stand in for it. The director's team should expect to keep the match. The skill gives no audit or legal advice, and qualified financial professionals should review the decision.